# Questions about Claude Code sessions left running

**Why did Claude Code give up before using all its retries?**

`CLAUDE_CODE_MAX_RETRIES` sets how often a failed API request is retried, 10 times by default, but `529` errors, which signal overload, can cut that short. One case is an API key used with an Opus model: the third `529` ends the retries, and Claude Code displays "Repeated 529 Overloaded errors".

**Can the session continue instead of showing that error?**

Yes, if you have set a fallback model. Claude Code then moves to the fallback model in place of displaying the error.

**My self-paced `/loop` finished an iteration with nothing scheduled. Can it run once more?**

Set `CLAUDE_CODE_LOOP_KEEPALIVE` to `1`. An interactive self-paced `/loop` then gets one additional iteration when an iteration from the second onward ends without anything scheduled.

**An MCP server started by the session sees every variable exported in my terminal. Is that adjustable?**

For stdio MCP servers it is. They inherit the shell environment unless you set `CLAUDE_CODE_MCP_ALLOWLIST_ENV` to `1`, which makes Claude Code spawn each one with only a safe baseline environment and the `env` configured for that server. A server that relied on some other inherited shell variable needs that variable in its configured `env`.

**How do I apply both switches to one terminal session?**

On macOS, Linux or WSL, export them before launching:

```bash
export CLAUDE_CODE_LOOP_KEEPALIVE="1"
export CLAUDE_CODE_MCP_ALLOWLIST_ENV="1"
claude
```